**OpenTelemetry tracing on the Claude API is listed as ZDR eligible. Does that make Managed Agents spans eligible too?**

It doesn't. API tracing is eligible for zero data retention (ZDR), with restrictions that apply to Covered Models, but a span has the same ZDR eligibility as the feature that produced it. The applicable endpoint is `/v1/messages`, the Messages API.

Claude Managed Agents isn't eligible for zero data retention, so spans from Managed Agents sessions aren't either, even though tracing is available for them. Once spans are delivered, the service that you chose holds them outside Anthropic, under its own retention and access controls.